**What do Claude API beta names look like?**

*I'm new to the Claude API and keep seeing long strings with dates passed as betas. Is there a format behind them?*

There is a usual one. Beta feature names on the Claude API typically follow `feature-name-YYYY-MM-DD`: a hyphenated feature name, then a year, month and day. The context editing beta, for instance, is named `context-management-2025-06-27`. Over raw HTTP the name goes in the `anthropic-beta` request header. The Python SDK takes it in the `betas` list and sets that header for you:

```python
client = Anthropic()

response = client.beta.messages.create(
    model="claude-opus-5-6",
    max_tokens=1024,
    messages=[{"role": "user", "content": "Hello, Claude"}],
    betas=["context-management-2025-06-27"],
)
```

The format is a typical convention and not a guarantee, so take each name from the feature's documentation.